A helpdesk supervisor with a growing ticket queue is collecting examples of what staff outside engineering have done with AI. Smartsheet reported several after its company-wide Claude rollout. The closest to his job concerns IT support: Claude-powered agents handled 30% of Smartsheet's IT helpdesk tickets automatically, taking on routine requests and reducing the queue for the support team. Other functions found their own uses. A technical account manager built a predictive churn scoring pipeline that connected Snowflake health data to Smartsheet. Sales teams scaled personalized outreach. The supervisor's list therefore has entries for IT, account management and sales, and the 30% figure, which is Smartsheet's own, applies only to the helpdesk.